**Writing a runbook for checking Claude workspace rate limits. Step one is gathering workspace IDs. Any gotchas I should note for whoever's on call?**

One is worth a line in bold: the List Workspaces endpoint includes the default workspace only when you pass `include_default=true`. Leave it off and the default workspace's ID isn't in your list, so the check skips it.

For a manual route, the IDs are shown under Workspaces in the Claude Console at `platform.claude.com/settings/workspaces`.

Each ID, which looks like `wrkspc_01JwQvzr7rXLA5AGx3HKfFUJ`, then goes into the Rate Limits API path `/v1/organizations/workspaces/{workspace_id}/rate_limits`, which returns that workspace's overrides. That endpoint is part of the Admin API, so the on-call person needs Admin API credentials. A key scoped to a single workspace doesn't work.